Changing data in ShipHero from Claude depends on write access, which is optional. A user who has it can add 3PL charges, record shipments, process returns, create purchase orders, build kits, move stock, adjust inventory, manage tags and holds, and create or update orders. These actions are available through ShipHero MCP, a plugin that connects Claude to a ShipHero account.